Anthropic's article "How Anthropic enables self-service data analytics with Claude", published June 3, 2026, takes a position on what makes analytics agents accurate or inaccurate. It argues that analytics accuracy is "a context and verification problem, not a code generation issue." The article lists this argument first among its topics, ahead of the three failure modes that cause most errors and the agentic analytics stack Anthropic built to address them.